The Mantle client is the SDK client that signs requests with SigV4, the AWS request-signing scheme, for Claude in Amazon Bedrock's `bedrock-mantle` endpoint. Python and TypeScript call it `AnthropicBedrockMantle`. In C# it is `AnthropicBedrockMantleClient`, in Go `bedrock.NewMantleClient()`, in Java `BedrockMantleBackend`, in PHP `MantleClient`, in Ruby `Anthropic::BedrockMantleClient`, and in Rust `bedrock_mantle::Client`. The standard `Anthropic` client can also be aimed at this endpoint through its base URL, but it then authenticates with a bearer token and nothing else.

```python
from anthropic import AnthropicBedrockMantle

client = AnthropicBedrockMantle(aws_region="us-east-1")
```